The `caching` option on the Claude API's beta advisor tool caches the advisor model's transcript between consultations by the executor model, and it pays off only with enough calls. At two or fewer advisor calls per conversation, the cache write costs more than the reads save. Break-even comes at roughly three calls, and the benefit grows beyond that. Long agent loops should enable it, while short tasks should leave it off.